The design-to-development handoff is the example of multi-MCP coordination in Anthropic's "The Complete Guide to Building Skills for Claude". It runs in four phases, each through a different service's MCP connection. Phase 1, Design Export, uses the Figma MCP to export assets, generate specifications and create an asset manifest. Phase 2, Asset Storage, uses the Drive MCP to create a folder, upload assets and generate shareable links. Phase 3, Task Creation, uses the Linear MCP to create development tasks, attach the links and assign them to engineering. Phase 4, Notification, posts a summary through the Slack MCP.